Response accuracy checks the correctness of the general company and product information that a Claude support chatbot gives to users, judged against what Claude was provided in context. Its target is 100 percent. Content generation effectiveness carries the same 100 percent target. That second metric measures how successfully Claude determines when to generate informational content and how relevant the content is. In Anthropic's car insurance example, it means identifying when to generate a quote and how accurate the quote is, which is vital information for a successful customer interaction.